**Q: I have two subagent files named alike in `.claude/agents/review/` and `.claude/agents/research/`, both with the same `name`. Different folders should keep them separate, shouldn't they? Claude Code seems to have just one.**

Separate subfolders don't separate them. Claude Code identifies a project subagent only by the `name` field in its frontmatter, so when two files under the same `.claude/agents/` directory declare the same name, Claude Code loads only one of them. Give each subagent a `name` that is unique across all subfolders.

For help finding duplicates, run `/doctor`, Claude Code's setup checkup. It reports files in the same directory that share a name and proposes renaming or removing all but one.